`workflow_run.status_ended` reports the end of a single workflow run in Claude Managed Agents (beta), where a run is one execution of a multi-agent program written by the session's agent. It says nothing final about the session. The agent reads the run's result next, and it can start a new run at that point. After the event arrives, keep reading the stream and check again for open runs before you call the work done.

```json
{
  "type": "workflow_run.status_ended",
  "id": "sevt_01ghi...",
  "workflow_run_id": "wrun_01J8XkN5uT3vHpLqRfWdY2",
  "result": { "type": "completed" },
  "processed_at": "2026-10-09T14:09:12Z"
}
```